**Chats and chat snapshots of removed users in Claude Team and Enterprise**

A user's chats stop being accessible to remaining members when that user is removed from a Claude Team or Enterprise organization. Chat snapshots that were shared with the organization fall under the same rule, so having shared a chat does not keep it available. Shared projects are treated differently, since they still appear under the "Team" or "Shared with me" tab after the removal.